**Briefing: the Code with Claude session on teaching agents to learn from your team**

Among the Code with Claude session pages on claude.com is one about teaching agents to learn from your team. It is published at https://claude.com/code-with-claude/session/ldn-ext-teaching-agents-to-learn-from-your-team and offers a recording to watch. Its summary names three topics.

**Instructions handled as code.** The page describes an agent that improves itself daily. The method is to treat the agent's instructions as code, which means they are "edited, reviewed, merged like any PR." PR stands for pull request, the software practice in which a proposed change is submitted, examined by reviewers and then merged into the shared version. Under this approach, a change to what the agent is told follows the same three steps as a change to a program.

**Skills aimed at reasoning.** The second topic is the writing of skills for agents. According to the summary, the skills in question teach agents how to think, and the page sets this explicitly against teaching them what to do.

**Team judgment that returns on its own.** The third topic is closing the feedback loop. A feedback loop is a cycle in which the response to an output is carried back to whatever produced it. Here the thing carried back is the team's judgment, and the session covers closing the loop so that this judgment flows back to the agent automatically.